To be safe, a developer at a furniture-assembly marketplace wrote a small Python function that inspects each outgoing SDK call and stamps an opt-in header on it. It has grown a list of special cases and needs maintenance.

For Claude Managed Agents (beta), the function duplicates work that the SDK already does. Calls on `client.beta.agents`, `client.beta.environments`, `client.beta.sessions`, `client.beta.vaults`, `client.beta.deployments` and `client.beta.deployment_runs` get `anthropic-beta: managed-agents-2026-04-01` automatically. Calls on `client.beta.memory_stores.*` get `agent-memory-2026-07-22` instead, also set by the SDK.

The helper can be deleted, leaving plain calls:

```python
client.beta.sessions.create(...)       # SDK adds managed-agents-2026-04-01
client.beta.memory_stores.create(...)  # SDK adds agent-memory-2026-07-22
```

Keeping it carries a risk. If it adds the general value to a memory store call, the request holds both headers and returns a 400.